Nadia keeps the books part-time for a small dance studio, and the owner has asked whether Claude could take on some of the payday and month-end work. Before she gives an opinion, Nadia wants to see, step by step, what Claude would actually do.

"Using Claude for your small business" on Claude Academy gives her that view. The resource walks through three workflows from the Claude for Small Business plugin and shows what Claude does at each step. The workflows are:

- plan payroll
- close the month
- get a Monday brief

The first two line up with the work that the owner asked about. Nadia can find the walkthrough under "Start here" in the collection "Claude for small business". If the studio decides to go ahead, the same collection offers "How to install and use the Claude for Small Business plugin" for setup.